**Handing one step to a dedicated helper in Claude Cowork**

When a skill in Claude Cowork reaches a distinct part of a job, such as research or drafting, it can start a helper made for that part. The helper works in a context of its own. Helpers of this kind are called subagents, and a Cowork plugin bundles the ones that its skills depend on, so they come with the plugin.